Jonas, a product manager, uses Cowork in Claude Desktop with his claude.ai sign-in. His company has moved engineers onto a Claude apps gateway and is about to restrict every laptop, his included, to gateway sessions. He asks the administrator whether he can keep working as before.

He can, with a trade-off. When `allowedProviders` is set in Claude Code's `managed-settings.json`, Cowork sessions must match the list. For Claude Desktop signed in to claude.ai, the administrator keeps Cowork working by adding `"anthropic"`:

```json
"allowedProviders": ["gateway", "anthropic"]
```

The same entry also allows Claude Code sessions that connect directly to Anthropic, so machines with this list no longer refuse those sessions. The administrator has to weigh that against the original goal. The `"allowedProviders": ["gateway"]` restriction requires Claude Code v2.1.285 or later.